Teachers using a course-planning tool sometimes receive a semester plan that ends in the middle of week nine. The developer's workaround is to ask Claude again and hope for a shorter answer. The logs for those attempts show `stop_reason: max_tokens`.

That stop reason means the response reached the output cap set by `max_tokens` on the Claude API. The recommended change is to raise `max_tokens` to 64,000.

Two findings from Anthropic's tests support the number. Only 7 of about 18,000 turns were longer than 64,000 tokens, and cost per solved task did not rise with the higher cap. Both are internal, directional results rather than guarantees, so after the change the developer watches how often `stop_reason: max_tokens` still appears and what each finished plan costs.